A warning from `claude plugin validate` can come from where a Claude Code plugin manifest declares `themes` or `monitors`. From release 2.1.129, top-level declarations of these continue to function, but the validator flags them, because the recommended location changed. Plugin authors should now nest both entries inside the manifest's `"experimental": { ... }` block.